**Q: An unexpected message turned up in my Claude Agent SDK message stream saying the app driving the session didn't respond. Where does it come from, and will I get flooded with them?**

It is an `SDKInformationalMessage` object, and it means one of your hook callbacks ran past its timeout. It appears in the message stream the first time a `Stop` or `SessionStart` callback times out in the main session. You won't be flooded: while your app stays unresponsive, at most one such message arrives per hook type. Look at whichever `Stop` or `SessionStart` callback you registered, and if it needs more time, set a higher `timeout` on its `HookMatcher`. `SessionStart` callbacks exist only in the TypeScript SDK.